A single Docker Compose host that runs a Claude Enterprise MCP tunnel normally stops accepting requests for a while during a change. With the standard deploy, that pause lasts until open calls have finished and the replacement tunnel client has connected. An operator who wants to avoid the pause can bring up a second Compose project out of the same deployment directory while the first one is still running, then shut the first one down. This procedure is called applying a change with no gap, and the install has to meet its four conditions before it can be used.